Claude Code, in Anthropic's description of its code modernization offering, brings together three things: AI code generation, deep codebase understanding and enterprise-grade security. Anthropic claims that this combination transforms how organizations approach code modernization, the work of bringing legacy software up to date. The statement appears on Anthropic's code modernization solution page on claude.com.